**Q: How long does a Claude Security scan take in GitHub Actions?**

That depends on which of the two scan types you run. The Claude Security plugin's pull request review looks only at one pull request's changes, and it takes minutes to tens of minutes, based on the size of the pull request. The scheduled scan covers the whole repository, and it takes minutes to hours, based on the size of the repository and on the model. The plugin's CI documentation gives these as ranges, not fixed durations. Its sample pull request workflow sets `timeout-minutes: 240` on each job.